The "lessons & missteps" content of a weekly agent report is a practice described in Anthropic's article "Building effective human-agent teams" (June 24, 2026). An Anthropic engineering leader and his team, who were using agents to work through a big backlog, asked the agents every week to compile a report including it, so that the agents would keep track of mistakes and avoid making them again. Over time, the leader was able to give the agents more and more complex code changes and spend less time guiding their day-to-day tasks.